**Test plan: catching two `fallbacks` mistakes before release**

*Scope.* The application chats with `claude-opus-5` on the Claude API and also submits batches. Chat uses server-side fallback, the beta feature in which the API retries a refused request on another model named or selected through `fallbacks`. Both mistakes below end in a 400 `invalid_request_error`.

**Test 1: the beta is on every turn.** Simulate a five-turn conversation and assert that each outgoing request sends `server-side-fallback-2026-07-01`. Checking only the opening request is not enough. Once a response adds a `fallback` content block to the history, the API accepts that block only on requests that carry a `server-side-fallback` beta.

**Test 2: the missing-beta error is recognized.** Replay a history that contains a `fallback` block, leave the beta off, and confirm that monitoring labels this message as a dropped beta:

```text
messages.{i}.content.{j}: Input tag 'fallback' found using 'type' does not match any of the expected tags: {tags}
```

**Test 3: batches are free of the field.** Build a batch from the same templates that chat uses and assert that no request in it sets `fallbacks`. The assertion must cover every request, since a single one with the field gets the whole batch rejected.

**Test 4: the batch error names the culprit.** Feed the error handler this message and check that it extracts both the index and the `custom_id`, which identify the request that set the field:

```text
requests[{index}] (custom_id='{custom_id}'): The `fallbacks` parameter is not supported for batch requests.
```

**Test 5: refused batch requests are retried.** With `fallbacks` removed, the API doesn't perform a fallback for batch work. Confirm that the application collects refused batch requests and retries them.